**Admin and Billing: the roles that can approve a link**

Admin and Billing are the two roles in a Claude organization that let a person approve linked billing for it, under the Claude Platform OAuth beta. Either role is enough. A person who holds neither one in any organization finds no organization offered on the approval page. If they click the button that returns to the app, its redirect URI receives `error=access_denied` and the app's `state` value.